Someone who joined your product through Claude closes their account, and your database still holds their name and email address. That information has to be deleted within 30 days after the closure, and a deletion request from the person obligates you to remove it as well. You may keep it only where law requires you to. Anthropic calls this information Sign-In Data, and the obligation comes from Section 2 of its Linked Identity Terms, which apply to apps offering the beta Sign in with Claude service.